# Reviewer's briefing: checking a Zoom Video SDK for Web integration

This briefing gathers points to check in a browser app built on the Zoom Video SDK for Web, based on the web reference in the partner-built Zoom plugin in anthropics/knowledge-work-plugins.

**Headers.** The reference advises configuring `Cross-Origin-Opener-Policy: same-origin` and `Cross-Origin-Embedder-Policy: require-corp` on the server for optimal performance with SharedArrayBuffer. It also notes that SharedArrayBuffer is elective, not strictly required, as of v1.11.2.

**Listener cleanup.** Event listeners should always be removed when a component unmounts. In React code, look for `client.on('peer-video-state-change', handler)` inside a `useEffect` that depends on `[client]`, with a returned function calling `client.off('peer-video-state-change', handler)`.

**Casts in screen-share code.** A double cast like the one below is the documented workaround, because the SDK's TypeScript types ask for `HTMLCanvasElement` even when a video element is used:

```typescript
const video = document.getElementById('share-video') as HTMLVideoElement;
await stream.startShareView(video as unknown as HTMLCanvasElement, userId);
```

**Chat.** As the reference describes it, the chat client comes from `client.getChatClient()` and emits `chat-on` once chat is ready. Messages to everyone go through `chatClient.send(text)`, private ones through `chatClient.sendToUser(userId, text)`, and incoming messages arrive on `chat-on-message`, whose payload includes `message`, `sender` and `timestamp`.

**Join failures.** Three errors are listed as common. `Invalid signature` points to an expired or malformed JWT, and the fix is a newly generated signature. `Session does not exist` means the host hasn't started yet, so the app shows a "waiting" message and retries. `Permission denied` follows a user refusing camera or microphone access, and the app should request permission again.